**The manifest says 1.x, but the lockfile has not caught up**

Editing the `anthropic` requirement to 1.x is only part of the dependency change in a Python project that keeps a lockfile. That file was produced for the earlier 0.x requirement and must be generated again, by the same tool that manages it. The command depends on that tool:

```
uv lock        # uv
poetry lock    # Poetry
pip-compile    # compiled requirements
pipenv lock    # Pipenv
```